To keep a person's approval in front of every outgoing message and every change when skills run on a schedule, admins of the sales plugin in Anthropic's knowledge-work-plugins repository are advised to adjust connector permissions. A morning briefing and a weekly deal signals digest are the README's examples of such runs. For tools that send, post or write, the recommended setting, out of allow, ask and block, is **ask**.